Priya administers the Claude Enterprise organization of a logistics firm. A dispatcher has moved to another team, and Priya wants her offboarding script to take him out of his old team's group instead of leaving that step on a manual checklist.

The Claude API's Remove RBAC Group Member endpoint does this job. An RBAC Group is a group of Users in the organization, and this endpoint removes one User from one group. Both IDs go in the path of a DELETE request:

```
DELETE /v1/organizations/rbac_groups/{rbac_group_id}/members/{user_id}
```

Priya's script fills in the group's ID and the dispatcher's user ID. Two conditions apply. The RBAC Groups API is available to Claude Enterprise organizations only, and membership of a group provisioned by an identity provider (source type `"scim"`) cannot be modified via the API.